Anthropic's model prices are quoted per million tokens (MTok), yet an invoice for Claude in Microsoft Foundry or Claude Platform on AWS counts something else. Access through certain Marketplace Platforms, these two among them, is invoiced in a dedicated unit of measure that has no use outside Marketplace Platform invoicing. Its name is the Claude Consumption Unit, shortened to CCU.